A connection to director.delulus.productions is one of two things packaged in a Claude marketplace plugin made for students of the Delulus Productions filmmaking course. That connection comes from the Delulus Director connector, which is listed alongside a second component, course-routing. The plugin that contains both has the same name as the connector: Delulus Director.